Operation IDs in the Zoom Phone API's Outbound Calling tag follow a single naming pattern. In the templates below, `{Level}` is a placeholder for one of four level names: Account, Site, User or CommonArea. Capitalization varies by verb, with the list and delete IDs starting in lowercase and the Get, Add and Update IDs starting with a capital letter.

```
Get{Level}OutboundCallingCountriesAndRegions
Update{Level}OutboundCallingCountriesOrRegions
list{Level}OutboundCallingExceptionRule
Add{Level}OutboundCallingExceptionRule
delete{Level}OutboundCallingExceptionRule
Update{Level}OutboundCallingExceptionRule
```